**Q: "Cross-app knowledge work" is pretty abstract. Can you show me a concrete request that suits Claude Cowork?**

Anthropic supplies one in the Claude product matrix, the table in its Claude Cowork product guide that shows when to use Chat, Claude Code or Cowork. The example task for Cowork reads: "Read the five vendor PDFs in my Downloads folder, compare them on price and SLAs, and put the result in a spreadsheet." The request has three parts. Cowork reads five PDF files from a local folder, compares the vendors on price and on SLAs (service-level agreements), and delivers the comparison as a spreadsheet.